**Pre-pass gates and what they cost**

Pre-pass gates in the `/claude-api hillclimb` loop are three checks made before a round's full eval of a Claude-powered app: the premise probe (is a changed config setting accepted?), the resolved-scope printout (do cases, reps, model and estimated cost match the plan?) and the canary (do errors and latency resemble the baseline's?). The argument for them is an imbalance in cost. No gate uses more than one case, whereas the pass behind them uses all cases.